# Retrospective: a half-finished rollout of Claude API user profiles

*An illustrative write-up from a team that runs a travel booking app.*

**Background.** Our app has a support chatbot named Pip, built on the Claude API. Travelers who chat with Pip are end customers, because they use Claude through our product.

**What we got wrong at the start.** We believed that, since travelers see only Pip, their conversations didn't count as customer use of Claude. The name on screen is irrelevant. Anthropic links each request to the calling organization, so traveler requests came in under ours.

**What we got wrong next.** We created a user profile for every traveler, which gave each one an ID from Anthropic, and marked the project done. The chatbot service never sent those IDs. Attribution requires the ID on every request made for the traveler, followed by a check that the requests carry it.

**The setup we should have followed:**

1. Create a profile per end customer and include its ID on each request made for that customer.
2. Check that end customer requests carry a user profile ID.
3. Complete the zero data retention (ZDR) requirements, if offering ZDR to end customers in promptable offerings on certain models. This step may start before the other two finish. We don't offer ZDR, so it didn't apply.

We had done only part of step 1 and none of step 2.

**Follow-up ownership.** Profiles need attention after launch as well. We named an owner for two events: a traveler's details changing, and Anthropic restricting or banning one of our user profiles.